# Code review: a change to the project CLAUDE.md for Claude Code

The pull request edits `./CLAUDE.md`, the team-shared instruction file that Claude Code reads in every session:

```markdown
- Run `npm test` before committing
- API handlers live in `src/api/handlers/`
- Format code properly
- My sandbox: https://sandbox.example.com/dana
- In all my projects, I prefer short variable names
- Never delete anything in `migrations/`

## Release procedure
1. Bump the version
2. Update the changelog
3. Tag the release
```

**Lines 1 and 2: keep.** A recent review caught a handler in the wrong directory, and a new teammate would need this context too. Both are good triggers for an entry, as are a mistake Claude makes a second time and a correction you retype from last session.

**"Format code properly": rewrite.** Claude Code treats this file as context, and specific, concise instructions are followed more consistently. Try "Use 2-space indentation".

**Sandbox URL: move.** Personal, project-specific values go in `./CLAUDE.local.md`, which applies only to you in this project. Add it to `.gitignore`.

**Variable names: move.** A preference for all your projects belongs in your user instructions, `~/.claude/CLAUDE.md` (or `CLAUDE.md` in the directory set as `CLAUDE_CONFIG_DIR`), which affect only you.

**"Never delete": not enough.** CLAUDE.md isn't enforced configuration. If the deletion must be blocked regardless of what Claude decides, use a PreToolUse hook.

**Release procedure: move to a skill.** CLAUDE.md should hold only facts needed in every session: build commands, conventions, project layout and "always do X" rules. Multi-step procedures and entries about one part of the codebase belong in a skill or a path-scoped rule. As the project grows, topic-specific files in `.claude/rules/` can scope instructions to file types or subdirectories.